Before turning on Claude Desktop's built-in browser (`builtinBrowserEnabled`, since version 2.2553.0) for a third-party (3P) deployment, network engineer Beatriz is drawing a traffic diagram. She wants to know which addresses leave the device when staff open intranet pages.

The browser checks public site addresses, query removed, against Anthropic's site safety list on `releases.claude.com`. That check is signed out and carries no account, organization or device identifier. The exception is an Admin Console organization, where the check is signed in and happens on the host that serves the configuration.

Some addresses are never sent: private addresses, names that resolve to them, names with an internal suffix, and single-label names such as `wiki`. One case needs a note on her diagram. A name under a public domain is checked even if only the company VPN resolves it.